Guidance added to the latest user message is a cache-safe way to steer Claude's thinking on the Claude API. The cached tools, system prompt and messages are all kept when the only change is new instructions in that newest message. Appending per-message effort has the same result. Changing `thinking.type` or `budget_tokens` between requests behaves differently: the cached messages miss, and the tools and system prompt can miss as well, depending on the model.